**How many arguments do I actually edit in this Python SDK call to get it onto Claude Sonnet 5.6? It has `model="claude-sonnet-5"`, `max_tokens=4096`, `thinking={"type": "disabled"}` and `output_config={"effort": "high"}`.**

Four, counting the model ID. Here's the migrated call:

```python
client.messages.create(
    model="claude-sonnet-5-6",
    max_tokens=20000,
    thinking={"type": "adaptive"},
    output_config={"effort": "low"},
    messages=[{"role": "user", "content": "..."}],
)
```

The thinking type becomes `"adaptive"`, the mode in which the model determines when and how much to think, because Claude Sonnet 5.6 returns a 400 error for `"disabled"`. Effort falls from `"high"` to `"low"`, the starting level for code that ran without thinking. `max_tokens` climbs from 4096 to 20000, since thinking uses output tokens.

The `messages` argument stays the same. Your response code also has to handle thinking blocks now.